A startup CTO wants her model comparison in Claude Code to finish quickly and not die partway through. The eval-audit-and-sweep skill, from the "Picking the Right Model" workshop, tells Claude to launch the sweep from the main session as a background process, because delegating it to a subagent that then exits tends to get the process tree reaped mid-run. Claude is also to run every cell (model-and-setting combination) of every trial concurrently, since the API will rate-limit if needed and most harnesses already retry on 429s. There is one caveat. Cells run under different concurrency loads have wall-clock latency that is not comparable, because retry backoff inflates duration. Tokens and cost are unaffected, but the TTLT (time to last token) plot is only indicative unless every cell ran under the same load.